**We hold a license for the clip that was taken down. Is a counter-notice the kind of option the ip-legal takedown skill would list for us, and what am I committing to?**

Yes. Option B in respond mode of the takedown skill in Anthropic's claude-for-legal ip-legal plugin is a §512(g)(3) counter-notice. It fits when you have a good-faith belief that the material was misidentified or removed by mistake, often because the use is licensed or fair use, or the sender doesn't own the work. You swear it under penalty of perjury and consent to federal court jurisdiction. The sender then holds the decision for 10–14 business days: if they sue, the content stays down, and if they don't, it is restored. An attorney evaluates before you file, and drafting starts with:

```
/ip-legal:takedown --counter
```